A plant identification app sends photos to Claude. While moving the request to `client.beta().messages()`, the Java developer notices that many types gain a `Beta` prefix, so he renames his method call to `addUserMessageOfBetaContentBlockParams`. The build fails on that line.

On the Claude Java SDK's beta `MessageCreateParams.builder()`, found in `com.anthropic.models.beta.messages`, the call that adds a user message made of content blocks is `.addUserMessageOfContentBlockParams(...)`, the same name as on the non-beta builder. What changes is the item type. The beta builder's method takes `BetaContentBlockParam` items, and an image is wrapped as `BetaContentBlockParam.ofImage(BetaImageBlockParam.builder()...build())`.

```java
// photo is a BetaImageBlockParam
.addUserMessageOfContentBlockParams(List.of(
    BetaContentBlockParam.ofImage(photo)))
```

His fix is to restore the original method name and keep the `Beta` types inside the list.